Three new hires at a translation bureau cannot reach the project tool through Claude, while their colleagues can. The administrator suspects something about the accounts themselves.

The Compliance API (`GET /v1/compliance/activities`) can confirm it. The bureau uses enterprise managed authorization (auto-connect) for this MCP server with Claude-issued auth, where Claude issues the identity assertion presented on a member's behalf. When an assertion is refused, the `mcp_server_managed_auth_token_exchanged` activity has `error_type` "identity_assertion_refused" and a reason code in `error_subtype`. Three codes concern the user:

- "not_org_member": the user's membership in the organization could not be confirmed.
- "email_missing": the user's account has no email address.
- "email_unsupported": the user's email address has a non-ASCII character.

One hire's address contains "ü", which matches "email_unsupported". Codes may be added over time, and an unfamiliar one should be treated as a generic failure.